**Our lab sends GPU work to Slurm. Where does binder-gauntlet put its files, and which parts become cluster jobs?**

The skill tells Claude to write into a working folder in the user's directory, for example `gauntlet/<target>/` with one sub-folder per round, and never into the skill's own folder. Where GPU work is dispatched as Kubernetes or Slurm jobs rather than run in the session, every structure-prediction run in Part A, the binding validation, goes out as a batch job the way the session submits its other GPU work. That includes complex re-predictions, monomer refolds, co-folds and the controls. Part B (the developability profile), the superpositions and the write-up stay in the session.